To find out why a particular case failed in a new eval of a Claude app, skip the raw `results.jsonl` and use the rendered output of `/claude-api build-eval`. While the baseline is the sole variant present, that output is simply a per-case table with click-through transcripts, or with trace-file links if the lite builder produced it. The file to open is `.claude/hillclimb/<flow>/report.html`.